An accessibility auditing service wants Claude to run small scripts inside client websites. For convenience, the developer planned to reuse a browser profile that is already signed in to those sites' admin panels.

That profile is the wrong place for `javascript_exec`, the scripting operation in the browser use tool (`browser_toolset_20260801`), which is disabled by default. Code it runs has the page's full privileges, including the page's cookies, storage and same-origin requests.

Four precautions go with enabling it:

- Use it only in sessions that hold no credentials.
- Keep the domain allowlist in force.
- Treat the returned value as untrusted input.
- Log the code Claude emits.

For the audit service, that means a signed-out session restricted to the allowlisted client domains, with every script recorded. The member is then switched on with `"configs": {"javascript_exec": {"enabled": true}}`.